A site-selection planner opens a saved trial record from a forecast. It has a long list of hospitals, a date with no day and a status in capitals, and she asks whether it should have been tidied.

Anthropic's Clinical Trial Forecast skill says to copy values exactly. Dates stay as the registry gives them, either YYYY-MM-DD or YYYY-MM. Status keeps the registry's upper-case form, such as RECRUITING or COMPLETED. Phases are written as a list:

```
["PHASE2"]
```

The site list has a purpose too. Every site's facility, city and country is kept for trials that are recruiting, not yet recruiting, enrolling by invitation or active, because the competitive-landscape tables come from them. The record she opened matches these rules.